`for question in questions:` drives multi-question document Q&A with the Claude Files API in Python. Each pass through the loop makes one `client.messages.create` call. Every request holds a single user message made of two blocks: the question as text, and a document block that points to the uploaded file by ID. Below, `questions` is a list of strings and `uploaded` came from `client.files.upload`.

```python
for question in questions:
    response = client.messages.create(
        model="claude-opus-5-6",
        max_tokens=16000,
        messages=[{
            "role": "user",
            "content": [
                {"type": "text", "text": question},
                {
                    "type": "document",
                    "source": {"type": "file", "file_id": uploaded.id}
                }
            ]
        }],
    )
```